**We built our own authorization service for self-hosted Claude Managed Agents and have `OTEL_LOGS_EXPORTER` set. Can both carry over unchanged from 0.18.0 to 0.20.0?**

Don't carry them over without review.

For the authorization service, update its rules and your settings. If you skip that, the server doesn't start, or the rules allow more than you intend.

For telemetry, check your headers and telemetry configuration. This applies to any deployment that has `OTEL_LOGS_EXPORTER`, exported traces, or `inference.headers`. Left unchecked, the server might not start, might export its log, or might have MCP and model calls rejected.

Do this work before the maintenance window. Put settings changes only in the new release's files, since the old release doesn't start with a setting that it doesn't support.